**Will Anthropic reject my Inference hooks verdict if it has keys beyond the documented three? I assumed strict schema validation.**

It won't. Unknown fields in the verdict body are ignored, so your AI security server may return a richer object alongside `action`, `deny_reason` and `reference_id`:

```json
{
  "action": "allow",
  "my_scanner_version": "7"
}
```

The limits for Inference hooks, a feature for Claude Enterprise organizations only, concern the response itself. Anthropic reads at most 64 KiB of the body, which bounds how much extra data you can add, and the body must be uncompressed. Redirects aren't followed, so answer from the configured URL directly. Cookies that your server sets are ignored.